"Why does this temperature look wrong, and has it always looked this way?" An energy analyst is asking this about one reading in TDengine IDMP. He also has a formula to try out and would like to put in a few trial numbers without causing damage.

All of these tasks fall under `idmp-attribute`, the attribute skill in the TDengine IDMP Plugin from the Claude plugin marketplace. The skill reads attribute definitions and values, so the analyst can see how the attribute is defined and what it holds. It checks history, which addresses whether the reading has always looked this way. It evaluates expressions, which covers his formula.

Two more uses round out the skill. `idmp-attribute` is for safely writing test data, which fits his trial numbers, and for reserving names.